**Q: We run Claude Code through a third-party provider. When I use `/feedback`, what does it produce, and how does that reach Anthropic?**

On third-party providers, and also when no Anthropic credentials are configured, the `/feedback` command writes a redacted archive of the transcript to your disk, in `~/.claude/feedback-bundles/`. The archive is meant for sending to your Anthropic account team, so pick it up from that directory and pass it along to them.

Send it before it ages out. Claude Code's automatic cleanup covers `feedback-bundles/` and deletes archives once they are older than the `cleanupPeriodDays` retention setting, which is 30 days by default.